To learn why an API error ended a Claude Code turn, a hook script reads the JSON that the `StopFailure` event passes to it. The category of the failure, such as `rate_limit`, arrives in `error`, and matcher filtering for the event works on that same field. Extra detail like `"429 Too Many Requests"` sits in `error_details`, but only when it is available. A third field, `last_assistant_message`, may also be missing, so scripts should not assume either optional field exists. All three come alongside the common input fields.